**Writing tests for a Claude Haiku 5.5 price helper in Python**

A small estimator is easiest to trust when its tests sit at the price boundary. This plain Python helper makes no API calls; it only encodes per-million-token rates.

```python
def input_cost(tokens, batch=False):
    rate = 0.10 if tokens <= 100_000 else 0.50
    cost = tokens * rate / 1_000_000
    return cost / 2 if batch else cost

def cache_write_rate(prompt_tokens, one_hour):
    if prompt_tokens <= 100_000:
        return 0.20 if one_hour else 0.125
    return 1.00 if one_hour else 0.625

assert round(input_cost(100_000), 4) == 0.01
assert round(input_cost(104_000), 4) == 0.052
assert round(input_cost(104_000, batch=True), 4) == 0.026
assert cache_write_rate(104_000, one_hour=False) == 0.625
```

The first assertion pins the edge. Claude Haiku 5.5 charges $0.10 per million input tokens for prompts *up to* 100,000 tokens, so exactly 100,000 stays cheap, and only longer prompts pay $0.50.

The value 104,000 was chosen on purpose. A prompt that measured 80,000 tokens on Claude Haiku 4.5 grows by approximately 30 percent on Claude Haiku 5.5, which uses the newer tokenizer of Claude 4.7 and later models. Old counts fed into the helper would place it in the wrong tier.

The third assertion covers the Batch API, which discounts input by 50% and does the same for output.

The last one checks prompt cache writes, which follow the same boundary. A 5-minute cache write costs $0.125 per million tokens below the line and $0.625 above it, while a 1-hour write costs $0.20 and $1.